An online tutoring company runs algebra sessions through the Claude API, and some last for hours. Student messages, explanations and worked problems keep accumulating until the conversation nears the token limit. Aiko, the developer, had planned to chop off the oldest messages.

Compaction fits better. It operates on the whole conversation in the current context window and distills it into a summary, so it addresses every kind of in-session growth. The cost is that verbatim detail gets compressed, and obscure specifics, such as a student's exact wording an hour ago, may be lost.

It is configured as a `context_management` edit. These Python values come from a Claude Cookbook demo that also used tool-result clearing, and the trigger there was tuned for demonstration:

```python
betas = ["context-management-2025-06-27", "compact-2026-01-12"]
context_management = {
    "edits": [
        {
            "type": "compact_20260112",
            "trigger": {"type": "input_tokens", "value": 180_000},
        },
    ],
}
```